**When is unrestricted networking actually justified?**

*I've run agents for a while and default to locking things down. Is there a case where full internet access is the right call in Managed Agents, and what should I do around it?*

There is one: the agent has to reach sites that you can't enumerate ahead of time. Reserve `unrestricted` networking in a Claude Managed Agents (beta) cloud environment for that situation. When it applies:

- Leave secrets and sensitive files outside the sandbox.
- Supply only the credentials that the task requires.
- Consider switching the `bash` tool's permission policy, which defaults to `always_allow`, to `always_ask` or `auto`.
- Consider watching the session's events.

If the destinations can be written down, use `limited` networking with `allowed_hosts`.